"Is this a pull request or a settings change?" asks the maintainer of a hiking-route recommender, who has been told to get Claude requests into the team's observability platform.

It depends on which kind of OpenTelemetry tracing she wants. SDK tracing is a code change: she installs the Anthropic SDK and registers a tracer provider. API tracing, where the Claude API emits the spans (the individual steps of a request), is set up by adding a destination in the Claude Console or with the Admin API, and it requires the Admin permission. Doing both setups shows a request's SDK and API spans in one trace. Claude Code can also set up the feature for her, given this prompt:

```text
Set up OpenTelemetry tracing with the Claude API and Anthropic SDK
```